**The three stages of a Claude Enterprise MCP tunnel**

A Claude Enterprise MCP tunnel comes together in three stages. First, the tunnel is created in claude.ai. Next, the tunnel stack is deployed. Last, the MCP servers are added as connectors. Each server needs to meet three conditions to take part: it uses the Streamable HTTP transport, it requires OAuth, and it stays within the limits for MCP servers.